The SDK Tool Runner does two jobs for a Claude API application that gives Claude tools. It processes responses in which Claude requests more than one tool, and it formats the tool results that go back to Claude. With both jobs covered, the developer writes none of that handling, and the Tool Runner is recommended for most applications. A hand-written loop is the better fit when the application needs direct control over how the calls run, for example to batch them in a custom way, impose its own order, or apply its own error handling.